A privacy program manager at a scheduling-software company finds that a recently approved practice isn't mentioned in the privacy policy, though nothing in the policy rules it out. He wonders whether silence alone is an emergency.

In sweep mode, the scan of saved outputs against the current policy, the policy-monitor skill of the privacy-legal plugin (GitHub repository anthropics/claude-for-legal) has a label for this: ADVISABLE update. It applies when the policy is silent but not in conflict with the practice. In the skill's words, the processing is "defensible without updating, but cleaner with it."

The other label, REQUIRED, covers a contradicted commitment or processing that is occurring with no policy coverage at all. If his item lands under ADVISABLE, the sweep report quotes the policy or writes "Silent", drafts language, and treats it as lower urgency but worth addressing at the next policy refresh.